When a member rates something or writes a comment in the Claude Console and chooses to send it, Anthropic's key protects the submission, even if the organization has set up customer-managed encryption keys (CMEK) on Claude Platform. An administrator looking for a switch to disable these submissions won't find one. They go through the **Feedback** option and are called Claude Console feedback.